**Common Room weekly prep brief: what's the order of steps?**

The `weekly-prep-brief` skill in the Common Room plugin (anthropics/knowledge-work-plugins repository) lays out four steps for Claude:

1. Get the week's external meetings, from a connected calendar or from the user.
2. Confirm the meeting list with the user.
3. Research each meeting.
4. Synthesize the weekly brief into one document.

Confirmation is placed before research, so the user reviews the list of meetings before Claude researches any account or attendee.